**Q: I can open the Foundry portal and our Azure subscription is active. That's everything for calling Claude in Microsoft Foundry, isn't it?**

You have two of the three required items. The third is an Azure role-based access control (RBAC) role for the Foundry resource, which is the object that holds your security and billing configuration and contains your Claude deployments. **Foundry User** and **Cognitive Services User** are examples of suitable roles. The full list is:

- an active Azure subscription
- access to the Foundry portal at https://ai.azure.com/
- an RBAC role, such as one of those two, for the Foundry resource

The Azure CLI is optional and serves to obtain Microsoft Entra ID tokens.